Suppose a cleanup script removes a service account from a workspace and then sends the identical DELETE a second time. The Claude API returns 200 for the repeat as well, even though the membership no longer exists. That behavior, called idempotence, belongs to the Remove Workspace From Service Account endpoint at `/v1/organizations/service_accounts/{service_account_id}/workspaces/{workspace_id}`. The script needs no special handling for a membership that was removed earlier, although it should still handle the 400 that an archived workspace produces.